For analysis or planning that depends on weather, the Claude marketplace on claude.com lists a plugin covering present conditions, expected conditions and past records. In the listing's words, it "Provides access to real-time, forecast, and historical weather intelligence for analysis and planning." That plugin is Vaisala Xweather, and its page is at claude.com/marketplace/plugins/vaisala-xweather.